**`navigate` (Claude Messages API browser toolset)**

`navigate` is the browser tool in the Claude Messages API that loads a URL or moves through history. Its input type, `BrowserNavigateInput`, has a string field `url` that accepts either a URL or one of three words: "back", "forward" or "reload". The protocol may be left off the URL, and it then defaults to https://. These are two separate example inputs, the first with no protocol and the second for history navigation:

```json
{"url": "example.com"}
```

```json
{"url": "back"}
```